Package installs keep failing for Dev, a biostatistician whose company hosts its own mirror of Python packages behind a login. He has Claude Science running code directly on his Windows PC through the **Run directly on this PC** setting, rather than in the default virtual machine.

The login explains the failures. With Claude desktop app version 19.39161 or later, packages come from the organization's package mirror if it has one, and installs fail when that mirror needs a login. Earlier versions of the app fetch packages from public PyPI.

Package source aside, the direct mode on Windows covers three kinds of work. Claude can run Python with pip packages, programs in the Program Files folder, and R scripts using the R that Dev has installed himself. His own R installation is therefore available for statistical scripts on that PC.